**Matching a directory at any depth in a Claude Code hook**

A hook that needs to fire for a directory wherever it is nested requires a specific pattern after Claude Code 2.1.214 (July 18, 2026). In that release the short single-segment form `dir/**` stopped reaching nested locations in `if:` conditions and matched `<cwd>/dir` alone, where `<cwd>` is the current working directory. Permission rules of type `deny` or `ask` were an exception and continued to match at any depth. For a hook condition, the any-depth spelling became:

```
**/dir/**
```